# Troubleshooting skill loading in an MCP host

These entries assume a host application built on the illustrative, non-normative sketch in SEP-2640, the Model Context Protocol (MCP) Skills Extension (created 2026-04-23, Final). In that sketch the model loads a skill, a directory with a `SKILL.md` of instructions, by calling `read_skill` with a `server` name and the `SKILL.md` `uri`.

**A user pastes a skill URI and the host rejects it as unknown.**
A server's `skills/list` result may be empty or partial, so absence from the listing proves nothing. A host should treat a `read_skill` call for a server and URI pair missing from its registry as the cue to call `skills/get`. The response is the entry a listing would have contained, and the skill is registered, verified and approved exactly as a listed one would be. An error from the server is the answer when it does not serve that URI as a skill.

**One of two same-named skills has vanished from the list.**
The registry is probably keyed by name. Names collide inside an origin and between origins, so the key is origin plus `SKILL.md` URI. Colliding names are qualified for display, neither entry is dropped, and loading does not change.

**A URI found in another skill's `SKILL.md` cannot be passed to the loader.**
A name-keyed tool forces a mapping back to a display name that the host may have qualified. Extend that tool to accept `server` and `uri` rather than adding a second one; URIs from users, server instructions or other skills then work as given. Local skills can use a reserved `server` value with the `SKILL.md` path as `uri`.

**The model read `SKILL.md` but the skill is not active.**
Check which tool was called. `read_resource` returns the content only, and `read_skill` is the sole activation route in the sketch.